**Q: Auto-allow is on, but prompts came back after I entered plan mode. Does the permission mode matter to the Claude Code sandbox?**

Yes, it does. Auto-allow lets Claude Code approve most sandboxed Bash commands without a prompt, but commands run in plan mode or auto mode are exceptions: Claude Code can still ask about them or block them. Both are permission modes, named `plan` and `auto`. Despite the similar names, auto mode is not the same thing as auto-allow. Auto-allow belongs to Bash sandboxing, the feature in which your operating system restricts where Claude's shell commands write and which hosts they reach. In either permission mode, don't count on auto-allow to approve every sandboxed command.